**A parent-level `read:analytics` key**

A `read:analytics` key created at the parent organization level lets both endpoints of the beta Usage and Cost Analytics API report on Claude usage or cost across child organizations, meaning the organizations linked under that parent. Each row sums the children by default. Two parameters alter this, and only a parent organization's key can use them. `group_by[]=organization_id` gives every child its own rows. `organization_ids[]` restricts the report to the listed children, and an ID that isn't one of them matches nothing.